**Q: I read SEP-2127 looking for the exact Server Card schema and couldn't find a full field listing. Where does the real spec live?**

It lives outside the SEP. SEP-2127 (Final, created 2026-01-21) charters the MCP Server Card extension to the Model Context Protocol, and the full specification is maintained in the GitHub repository `modelcontextprotocol/experimental-ext-server-card`.

Inside that repository, the TypeScript file `schema.ts` is the single source of truth, and it defines the precise field set of a Server Card, the static document describing a remote MCP server. Two other files are derived from it: the generated `schema.json`, and `docs/discovery.md`, which holds the discovery mechanics. When you need to know exactly what a card may contain, check `schema.ts`.